The idle-break gate is the check that a Claude Managed Agents client uses to decide when to leave its event-stream loop. It exits on `session.status_terminated`, and it exits on `session.status_idle` only when `stop_reason.type` is something other than `requires_action`. In this TypeScript SDK example, which uses the beta namespace, `handle` is the developer's own event handler:

```ts
const stream = await client.beta.sessions.events.stream(session.id)
for await (const event of stream) {
  handle(event)
  if (event.type === 'session.status_terminated') break
  if (event.type === 'session.status_idle') {
    if (event.stop_reason.type === 'requires_action') continue
    break
  }
}
```